An authentication failure involving an empty credential usually traces back to an environment variable that was blanked but remains exported. The Anthropic SDK picks credentials by precedence, and an empty string can still take its place in that order, which can disrupt a Workload Identity Federation setup. Writing `VAR=""` therefore does not solve the problem. Remove the variable from the environment entirely with `unset VAR`.